**Q: Our office proxy inspects TLS, and its root certificate is only in the Windows certificate store. How does git inside srt come to trust it?**

You have to supply that root yourself. The Windows (alpha) sandbox of Anthropic Sandbox Runtime (srt) steers Git for Windows to its OpenSSL backend, and git on that backend reads a PEM bundle, not the Windows certificate store. A root that lives only in the store is invisible to it.

The requirement applies to a host that does not terminate TLS itself and whose network path needs such a root, as with a TLS-inspecting corporate proxy. That host must set `GIT_SSL_CAINFO` to a PEM bundle that contains the root.